**Q: Inherited a project that calls Claude "on Google Cloud" and need to control where inference runs. What do I find out first?**

Find out which of the two offerings it uses, because they set inference location in different ways.

On **Claude Models on Google Cloud (Anthropic managed)**, the `inference_geo` request parameter is available with Claude 4.6 and later models. Its values are `"global"` and `"us"`. Workspaces there default to `"global"` and that default is read-only, so US-only inference means sending `inference_geo: "us"` on each request.

On **Claude Models on Google Cloud (Google managed)**, `inference_geo` is not applicable. The endpoint URL or inference profile determines the inference region, which is the same arrangement as on Amazon Bedrock. In that case, the place to look is which endpoint or profile the project calls.